Cache reads, the tokens served from Claude's prompt cache, have no single price across models. Each rate is a percentage of the model's base input price:

| Rate | Models |
| :---- | :---- |
| 2.5% | Claude Fable 5.2, Claude Mythos 5.2, Claude Fable 5.1, Claude Mythos 5.1 |
| 5% | Claude Opus 5.6, Claude Opus 5.5, Claude Sonnet 5.6, Claude Sonnet 5.5 |
| 10% | Other models |

On Claude Mythos 5.1, 2.5% of the $10 base gives $0.25 per million tokens.